Six nearly identical commands clutter a runbook at a piano-tuning marketplace, two for each artifact that the team vets before installing an MCP tunnel in Claude Enterprise. One loop, run with cosign 3 or later, does the job:

```bash
(
  set -- \
    --certificate-identity-regexp '^https://github\.com/anthropics/(mcp-gateway|tunnel)/\.github/workflows/publish\.yml@refs/heads/main$' \
    --certificate-oidc-issuer https://token.actions.githubusercontent.com
  for REF in \
    us-docker.pkg.dev/anthropic-public-registry/charts/tunnel@<chart-digest> \
    us-docker.pkg.dev/anthropic-public-registry/images/tunnel-gateway@<gateway-digest> \
    us-docker.pkg.dev/anthropic-public-registry/images/tunnel-client@<client-digest>
  do
    cosign verify "$@" "$REF" > /dev/null &&
      cosign verify-attestation --type slsaprovenance1 "$@" "$REF" > /dev/null &&
      echo "Verified $REF" || exit 1
  done
)
```

`set --` holds the identity and issuer arguments that both cosign commands share. For the chart and each image, `cosign verify` checks the signature and `cosign verify-attestation` checks the provenance, and any failure ends the loop. The digests come from the MCP tunnel releases page, which also gives a new identity value if the signing identity changes. Deploy only after three `Verified` lines.